**Backward compatibility in SEP-1686**

SEP-1686, the Model Context Protocol (MCP) tasks proposal created 2025-10-20, declared that it introduced no backward incompatibilities. It gave four guarantees. Existing requests behaved identically whether or not they carried task metadata. A server with no understanding of tasks handled requests normally. Protocol version negotiation was not required, and capability declarations were not needed. These guarantees describe the design as accepted in that proposal, which is preserved as history; later protocol changes are not reflected in it, and the current MCP specification is authoritative.